**Questions operators ask about Claude Code behind an `ANTHROPIC_BASE_URL` gateway**

*Does my gateway receive the same traffic as `api.anthropic.com`?*
Nearly. Claude Code regards the gateway as an Anthropic-format endpoint and sends the same beta headers and body fields, minus a few diagnostics and defaults kept for direct connections. What is withheld varies by release, so avoid depending on it.

*Why do requests for my alias contain adaptive reasoning?*
Model names that Claude Code doesn't recognize are handled as current models. They receive `thinking: {"type": "adaptive"}`, as do Claude Opus 4.6, Claude Sonnet 4.6, Claude Haiku 5.5, Claude Fable 5 and later models. No beta header accompanies the field.

*Can the `ANTHROPIC_DEFAULT_*_MODEL_SUPPORTED_CAPABILITIES` variables describe my models?*
Not in this setup, where they have no effect. They apply only to the provider configurations `CLAUDE_CODE_USE_BEDROCK`, `CLAUDE_CODE_USE_VERTEX`, `CLAUDE_CODE_USE_FOUNDRY` and `CLAUDE_CODE_USE_MANTLE`.

*What happens if I leave out `count_tokens`?*
No error occurs. Claude Code switches to a character-based estimate, so `/context` is approximate until the endpoint is exposed. A Claude apps gateway, Anthropic's self-hosted gateway, differs: there Claude Code can send a billed request to obtain the count.

*Will auto mode cope if the gateway breaks server-side classifier review?*
Only for a limited time. The review uses an `anthropic-beta` value, the `safeguards` body field and the `safeguard_results` response field. Claude Code can use its own classifier requests if the pair or results are removed, tool-use IDs are rewritten, or a `400` names the value or field. In v2.1.345 or later, that fallback ends on February 16, 2027. From v2.1.319, sessions where a variable turns off feature-flag fetching can already have none. Responses that are cut short or unreadable end in denials with no verdict.